`/analyze`, in Anthropic's Data Analyst plugin, has a specific procedure for when a data warehouse MCP server is connected, giving Claude direct access to the warehouse. Claude explores the schema to find relevant tables and columns, writes SQL to extract the data, and executes it. A failed query is debugged and retried by checking column names, table references and the syntax of the specific SQL dialect. If the results look unexpected, sanity checks come before any further work.